**Q: Our office network sometimes hangs while opening connections. With Anthropic's Python library, can connect time get its own limit, separate from reading and writing?**

Yes. Pass an `anthropic.Timeout` object instead of a single number. It accepts `read`, `write` and `connect` keywords for granular control:

```python
import anthropic

client = anthropic.Anthropic(
    timeout=anthropic.Timeout(60.0, read=5.0, write=10.0, connect=2.0),
)
```

The `connect=2.0` keyword is the one that addresses your case. When one overall value is enough, a plain float works and is interpreted as seconds, as in `anthropic.Anthropic(timeout=20.0)`. Without any setting, the default request timeout is 10 minutes.

Be careful where the class comes from. Since version 1.0 of the Anthropic Python SDK, `anthropic.Timeout` is `httpx2.Timeout`, and a `Timeout` from the `httpx` package is rejected or fails at request time.